An organization with an existing Anthropic commitment can put that commitment toward an application security platform for finding, prioritizing, and fixing vulnerabilities. The option depends on already holding such a commitment, and the purchase goes through the Claude Marketplace. The product sold there on these terms is Checkmarx, whose Fusion engine, Triage Assist, and Remediation Assist use Claude's reasoning.